**`srt-win profile status` rechecks exclusions**

`srt-win profile status` reports on the profile read grant of Anthropic Sandbox Runtime (srt) on Windows (alpha), and it looks again at each exclusion whose deny could not be written.

```
srt-win profile status
```

An exclusion that has been opened up since the grant ran is reported as `unprotected`, meaning readable to the sandbox account, at the next session start. One that can be denied by now is denied by the next run of the grant. A grant reads as incomplete only when a run was cut short.